On paper, "the story includes the child's name and favorite animal" is a fine scoring rule for a bedtime-story app built on Claude. The developer has reread the rule list three times, finds nothing wrong, and is ready to score the full test set.

Rereading cannot show whether the list works. A rubric, the criteria that a grader applies to each output, can look sensible in the abstract and still reward the wrong thing. Here, a flat story that names the child and the otter in one line could earn full marks. The only way to catch such misgrading is to look at what the rubric actually does on real outputs. The `/claude-api build-eval` workflow therefore runs the grader on a handful of cases and shows the grades alongside the outputs, so the app's owner can read both together.